**New model drops. What does Doppel do, and how fast?**

An automated suite at Doppel runs the new model against the company's golden datasets, which are labeled examples kept for each main workload, and against its sealed holdout set, which models are never tuned against. The suite compares the newcomer's accuracy and cost with those of the model currently in use, and this usually happens within a day, according to Anthropic's Doppel case study. The switch itself is a human decision: the machine learning engineer who owns that problem area at Doppel makes the call on whether to change models.